**What a tutoring app still has to save**

A language-tutoring app moved its chats to message threads, which store conversation content on the server, and the developer plans to delete the local history table. A learner might close the laptop on a paused reply and come back hours later to finish it.

The table should stay. When Resumable Messages (a Claude API beta feature) is combined with a message thread, the thread stores the complete blocks and the app keeps the resumption token. A response on a thread might not get a token at all. The thread's server storage also expires long before the token does, so the app keeps its own copy of the conversation and the complete blocks as well.

One edge case affects that copy. If a turn ends with no complete block and the app doesn't resume it, the local conversation keeps that turn's `assistant` message, with empty `content`.